**`limit` on List Sessions**

`limit` is an optional int32 query parameter on `GET /v1/sessions`, the List Sessions endpoint of the Claude API's Managed Agents beta. It sets the maximum number of results to return, and the highest value it accepts is 100. This curl request asks for at most 20 sessions in the response.

```bash
curl "https://api.anthropic.com/v1/sessions?limit=20" \
    -H 'anthropic-version: 2026-10-21' \
    -H 'anthropic-beta: managed-agents-2026-04-01' \
    -H "Authorization: Bearer $ANTHROPIC_API_KEY"
```